Consistently low output quality is the evaluation signal that an Agent Skill, a set of packaged instructions for Claude, keeps falling short of correct, useful results. The response is to rewrite the instructions or add validation steps. Persistent failures across updates are a separate signal with a different outcome: the Skill should be deprecated.